Kenji, a data engineer, has short recaps of his company's wiki passages in one file and the passages in another. Joining them and tracing a recap back to its page is error-prone, so he wants a single tidy format.

The summary-indexing code in the Claude Cookbook guide on retrieval augmented generation (RAG), published July 2, 2024, keeps everything in one JSON record per chunk (document piece). Each record has four fields: `chunk_link`, `chunk_heading`, `text` and `summary`. The first three are copied from the original chunk, and the last holds the summary that Claude wrote. In Python:

```python
summarized_doc = {
    "chunk_link": doc["chunk_link"],
    "chunk_heading": doc["chunk_heading"],
    "text": doc["text"],
    "summary": summary,
}
summarized_docs.append(summarized_doc)
```

After the loop, the full list is written out:

```python
with open(output_file, "w") as f:
    json.dump(summarized_docs, f, indent=2)
```